An aquarium-maintenance company runs all its jobs on one CI runner, where a Claude API key is defined for the whole project. A developer adds a job that connects the company's Amazon S3 bucket, gives it an admin token, and assumes the newer secret wins.

It doesn't. The job drives the Admin API for customer-owned storage, the Enterprise Frontier Safeguards (EFS) beta feature that keeps a workspace's Sealed Safety Data in a bucket in your own cloud account. Its requests need an `org:admin` access token from an account with the admin role, read from `ANTHROPIC_AUTH_TOKEN`. When `ANTHROPIC_API_KEY` is also set, the `ant` CLI sends the API key, and the Anthropic SDKs do the same. The job should clear the key before its first call:

```bash
unset ANTHROPIC_API_KEY
export ANTHROPIC_AUTH_TOKEN="<org:admin access token>"
```